A consultant has one client, a regional gym chain, whose ad results have slipped. Working out why will take several steps across more than one ad platform, all for this single business.

The Windsor.ai for Paid Media plugin for Claude includes `paid-media-analyst`, described in its listing as a paid media analyst for one business or one client in Windsor.ai. It is meant for multi-step performance work across that business's ad platforms, among them Google Ads, Meta Ads, TikTok Ads, LinkedIn Ads, Microsoft Ads and Amazon Ads. Its scope of one business or one client matches the consultant's case. For running the same review across many accounts at once, the plugin includes a different analyst, `portfolio-analyst`.